# Decision guide: placing information for Claude API citations

Citations in the Claude API, supported on all current Claude models, tie Claude's claims to passages in document blocks you send with `"citations": {"enabled": True}`. Where you put information determines whether and how it can be cited.

**The information should guide the answer but never appear as a quote.** Use the document block's optional `context` string, a top-level field beside `type`, `source`, `title` and `citations`. Claude can read it when forming a response, yet no citation will point to it. A warning about an old document fits here: the Claude Cookbook citations notebook (Python, `claude-sonnet-5-5`) notes in `context` that a PetWorld loyalty program article has had no update for 12 months and asks that the user be told it may be incorrect.

**The information is prose that users should verify sentence by sentence.** Send a plain text document. It is chunked into sentences automatically, and a `char_location` citation can quote a single sentence or a run of consecutive ones, though nothing smaller than a sentence. The notebook's loyalty answer had one two-sentence citation and two one-sentence citations.

**You need to set the citation unit yourself.** Use a custom content document, where you define chunks of any size and receive `content_block_location` citations.

**The information is in a PDF.** Send a PDF document and expect `page_location` citations, which locate a passage by page numbers only. If naming the page is enough for your interface, nothing more is needed. If readers need the passage marked, add a third-party library that finds the returned cited text in the page contents. The notebook pairs Claude with PyMuPDF, loaded through `import fitz`, and writes out a new PDF with the cited passages highlighted.